**Q: I thought Claude's voice mode was only for open-ended chatting. Can it do anything with a long, dense report I need to understand?**

It can. Voice mode is Claude's spoken conversation feature, and working through a dense document is one of the things it suits. Add the document to the conversation, then ask your way through it out loud. You might begin with what the report says, move on to what's missing from it, and finish with where you would push back. Because the exchange is spoken, you can ask the next question as soon as it occurs to you, or cut in mid-sentence if Claude is heading somewhere you didn't intend.